Calls to the wait tool (`wait_20261101`) are answered by your application, not by the Claude Messages API. With the tool in `tools`, Claude Opus 4.8 and newer models, which support async tools, can call `wait` in any response, even when no async call is running. The response has a `stop_reason` of `tool_use` and a block like this:

```json
{ "type": "tool_use", "id": "toolu_02", "name": "wait", "input": { "timeout_seconds": 120 } }
```

Write the tool loop yourself, because the SDK's tool runner answers a wait call with its error for an unknown tool.